# Worked example: resuming a Claude Code session while MCP servers connect

Priya resumes yesterday's Claude Code session with tool search enabled, which is the default. Two MCP (Model Context Protocol) servers, one for her issue tracker and one for her database, are still connecting when she types: "Look up that issue again, then check the related rows in the database."

**Step 1: a tool from the saved conversation.** The issue lookup tool already appears in the saved conversation, so Claude can call it even though its server has not connected yet. The server is on its first connection attempt, so Claude Code holds the call for as long as 10 seconds. The server connects within that window, and the call runs as soon as the tool is available.

Had the server missed the window, the call would have failed with this tool error:

```
No such tool available
```

**Step 2: a tool Claude has to find.** The request also needs the database server, which is still connecting in the background. Claude waits for it before continuing, and with tool search that pause happens inside the `ToolSearch` call. In a configuration without tool search, Claude would use the `WaitForMcpServers` tool for the wait.

**Variation: the server connects mid-task.** Suppose the database server finishes connecting while Claude is busy with the issue. Because tool search is on, Claude Code passes that server's tool names to Claude on the following request, within the same turn. Claude can search for the database tools and call them, and Priya does not need to send a second message.